`subagents` and `workflows` are the two blocks inside a `multiagent_20261001` config in Claude Managed Agents (beta). The first covers agents that the lead (coordinator) spawns as threads, and the second covers agents used in workflow runs. Each block carries its own `predefined_agents` list and its own `inline_agents` setting, so the two lists do not have to match. In this Python SDK fragment, an engineering lead has three subagent entries and one workflow entry, where `reviewer` and `test_writer` are previously created agents:

```python
"subagents": {"type": "enabled",
              "predefined_agents": [reviewer.id, test_writer.id, {"type": "self"}],
              "inline_agents": {"type": "disabled"}},
"workflows": {"type": "enabled",
              "predefined_agents": [reviewer.id],
              "inline_agents": {"type": "disabled"}}
```